Environment keys are the credentials that workers authenticate with in self-hosted Claude Managed Agents, and a database restore reverts them to the backup's state. This has two effects. A key that you revoked after the backup works again, so you need to revoke it a second time. A key that you created after the backup is gone, so any of your own workers that relied on it need a new one. The `cma-server-admin` tool handles both jobs through its `list-keys`, `revoke-key`, and `mint-key` commands.